**The example query in the Bedrock course's RAG walkthrough**

The query "What did the software engineering dept do last year?" is the test question in the RAG (Retrieval-Augmented Generation) example of the Claude Academy course "Claude with Amazon Bedrock". Searched against the chunks of a sample report, it returned two results scored by cosine distance, where lower means more similar. The software engineering section ranked first with the lowest distance, 0.71, and the methodology section followed at 0.72.